`actor_outside_organization` is an optional boolean on `claude_artifact_published` activities in the Compliance API feed (GET `/v1/compliance/activities`). It is true when the person who published belongs to a different organization than the organization that owns the artifact, such as someone who was invited by email and accepted editor access. Older events do not include the field at all, and a client should treat its absence as false.